Instructions given to Claude Code through CLAUDE.md files, skills, agents and commands can contain prompting patterns that were written for older models. Version 2.1.283 introduced an audit that looks for those patterns. When it runs on Claude Code configuration, its report puts stale paths, stale commands and instruction files that contradict each other first, and it preserves the thinking keywords that Claude Code documents. The audit is run with the following command, also available as `/checkup prompt-audit`:

```
/doctor prompt-audit
```